Microsoft Foundry gives four Claude features three different statuses. Server-side `fallbacks` is not supported. Task budgets are in beta, with the header `task-budgets-2026-03-13`. Thinking block-binding controls (`thinking.block_binding` and `input_transformations`) are unconfirmed, which means nobody verified them either way for Foundry. Cache diagnostics, the opt-in feature enabled with the `diagnostics` object, is unconfirmed too: its docs page does not list Foundry, so it should be tested there before any code depends on it.